Paying or using more than is available can push a balance below zero in a Leveraged Buyout (LBO) model where that is impossible; `MAX(0, ...)` or `MIN` functions are the prescribed remedy. A model that can't calculate because of a circular reference needs a different repair: interest-type calculations should be based on beginning balances so the loop is broken. These two remedies are given in the common-errors table of the lbo-model skill, which belongs to the model-builder plugin in the anthropics/financial-services repository.